Grace's company tracks work in Jira, chats in Teams and keeps its runbooks in Confluence, and as the person who manages internal tools she must check whether these fit before rolling anything out. Anthropic's knowledge-work engineering plugin, from `anthropics/knowledge-work-plugins`, groups its MCP integrations into six categories, each with example tools: source control (GitHub, GitLab), project tracker (Linear, Jira, Asana), monitoring (Datadog, New Relic), incident management (PagerDuty, Opsgenie), chat (Slack, Teams) and knowledge base (Notion, Confluence). All three of her tools appear there. The named products are examples and not the whole set, so for her team's less common monitoring tool Grace opens the plugin's `CONNECTORS.md`, which holds the full list of supported integrations.